**Q: We wrap both Claude Code and `git` with scripts on our self-hosted runners. What has to change in them for v2.1.345?**

For an update to Claude Code v2.1.345 or later, wrappers for either Claude Code or `git` should pass on every argument you don't block on purpose, and every environment variable except your own secrets.

There's an exception when sessions use your own API key or an LLM gateway. In that case, keep your Claude Code wrapper's list of variables, and add `CLAUDE_CODE_IGNORE_PERSISTED_TRUST` plus the variables that the v2.1.339 and v2.1.341 entries name. Also update any copy of Claude Code that the wrapper starts. Test on one runner before updating the fleet. Self-hosted environments are in public beta on Team and Enterprise plans.